# Case study: a leak on a tunnel page that shows only a Tunnel token

Dana is an Owner in a Claude Enterprise organization with a research preview MCP tunnel in claude.ai. After learning of a leak, she opens the tunnel's page and finds no banner and no **Beta token**, only a **Tunnel token**. A page looks this way when the organization doesn't have access to MCP tunnels.

She checks what the token allows. If rotating were her only option, she would use the **Beta token** steps. She can show its value, so the steps for a tunnel marked "This is a beta tunnel" apply.

Dana begins on the **Tunnels** page, where **Manage keys** under **Tunnels API** lets her revoke each active Tunnels API key. Next, she opens **Organization settings > Connectors** and removes both custom connectors that point at the tunnel domain. Only then does she archive the tunnel, knowing that the action is permanent.

Her message to the Anthropic account team reports the leak. Since the page showed no banner, it also asks for access to MCP tunnels, without which the team can't set up a new tunnel.

One check remains, and only the first case that applies is followed:

- **A private key, cluster, or host could be exposed:** follow the compromised MCP tunnel response, which also covers an Owner's account that could be exposed.
- **An Owner's account could be exposed:** secure the account and check each tunnel.

The engineer reports that the host running the tunnel stack may have been accessed. That matches the first case, so Dana moves to the compromised MCP tunnel response.